**How to give the Python SDK credentials for Claude Models on Google Cloud (Anthropic managed)**

The `AnthropicGoogleCloud` client in the Python SDK reads its access token from Application Default Credentials (ADC), and it accepts any source that ADC supports. These steps assume that account setup is complete and that the project and workspace ID are set, for example through `ANTHROPIC_GOOGLE_CLOUD_PROJECT` and `ANTHROPIC_GOOGLE_CLOUD_WORKSPACE_ID`.

1. Pick the credential source that matches where the code runs.
   - On a development machine, sign in with `gcloud auth application-default login`.
   - On Google Cloud, such as Cloud Run, GKE, or Compute Engine, the service account attached to the workload is picked up automatically.
   - With a service account key file, point `GOOGLE_APPLICATION_CREDENTIALS` at the file's path. That variable belongs to ADC. The client defines no environment variable of its own for the credential.
   - With Workload Identity Federation or service account impersonation, use the same configuration you would for any other Google Cloud API.

2. Confirm that ADC works by asking it for a token:

```bash
gcloud auth application-default print-access-token
```

3. Create the client with no credential arguments and send a message:

```python
from anthropic import AnthropicGoogleCloud

client = AnthropicGoogleCloud()

message = client.messages.create(
    model="claude-opus-5-6",
    max_tokens=1024,
    messages=[{"role": "user", "content": "Hello, Claude"}],
)
print(message)
```

The bare constructor works because ADC is the last entry in the client's lookup order. A token provider passed at creation is checked first and a Google credentials object second. The client takes the first one it finds, so with neither supplied it falls through to ADC.